Joining, starting media and leaving are three actions that an Android app on the Zoom Video SDK should model as explicit state transitions, meaning that each one is a deliberate move from one state to another. The recommendation is among four Android design guidelines in the partner-built Zoom plugin for Claude, found under its Video SDK skill in Anthropic's knowledge-work-plugins GitHub repository.